**Odd thing: our catalog page shows a long paragraph about one particular skill where the plugin's summary should be. The `plugin.json` I downloaded says something else. Which is wrong?**

Neither. In the Claude Enterprise Plugins API, a plugin's `description` can be the full `description` of one of its skills rather than the text from the manifest. That explains both symptoms. The value can differ from `.claude-plugin/plugin.json` in the files you get from `GET /v1/organizations/plugins/{plugin_id}/versions/{version}/content`, and it can run past the 500 characters that an uploaded manifest allows.

Build the catalog page to accept longer text, and don't treat a mismatch between the API field and the downloaded manifest as an error.